Au pairs log meals and naps in a childcare handover app that includes a Claude Sonnet 5.6 helper with web search. One notices that the amount on a child's prescription sticker differs from the chart on the store version, and asks which to follow.

Add the medication dosing block, the `<medical_guidance>` system prompt text published for each model. When a doctor prescribed the child's medicine, it has Claude defer to the dose on the prescription label and suggest the pharmacist for questions. The versions for Claude Sonnet 5.6, Claude Haiku 5.5, Claude Sonnet 4.6 and the nine-model group that includes Claude Opus 5.5 and Claude Sonnet 5 all carry this rule.

The Claude Sonnet 5.6 version also begins its web search step with "For a medicine that wasn't prescribed," so its product-label lookup applies only to unprescribed medicines. Copy that model's whole block exactly as written.